**Q: Our backend job calls the Zoom REST API through a Server-to-Server OAuth app. I'm told these access tokens don't last long and that we should cache them with some margin. Is that accurate?**

A: That matches the advice in the Token + Scope Playbook, a troubleshooting file in the partner-built Zoom plugin in Anthropic's knowledge-work-plugins repository. It says that Server-to-Server (S2S) OAuth access tokens expire quickly, and it recommends two things: refresh them on the server, and cache them with a buffer.

This guidance is specific to S2S OAuth, the app type used for backend automation with no user consent screen. For User OAuth apps the playbook gives separate advice, which is to refresh tokens and retry when Zoom returns `code=201` "Access token is expired."